**Q: I need to give Claude Fable 5.2 an extra tool partway through a session. Do I just append it to `tools`?**

Editing `tools` fails the prefix check on Claude Fable 5.2, which returns a 400 error when anything before a thinking block has changed. Use mid-conversation tool changes (beta), where you add or remove tools in a `role: "system"` message. Send the `inline-tools-2026-09-15` beta header on the Claude API, Claude Platform on AWS, Claude Models on Google Cloud (Anthropic managed), and Microsoft Foundry.

A second header, `mid-conversation-tool-changes-2026-07-01`, works for changes that name a tool by reference. It has its own list of supported platforms, so confirm that yours is on it before relying on that header.